Justin Steele, co-founder of the nonprofit grant prospecting company Kindora, previously spent a decade at a major tech company, where he led one of its largest philanthropy teams and oversaw nearly $700M in total giving across the Americas. Drawing on that experience as a funder, he says program officers have specific priorities and only "want to talk to you if you're in my area of interest." Anthropic's case study of Kindora adds that broad outreach rarely leads anywhere.